**`Content-MD5` on an Artifact version download**

`Content-MD5` is a base64 response header that the Claude Compliance API sends, when available, from `GET /v1/compliance/apps/code/artifacts/{artifact_id}/versions/{version_id}`, the endpoint that streams one version of an Artifact. It appears only on a single file stored uncompressed. A ZIP archive, which a client requests with `multi_file_format=zip`, therefore never has it. Whenever the header is present, the client should check the response body against it.